**What the "bound to a different conversation" message can report**

The "bound to a different conversation" error is the Claude API's 400 response to a thinking block that fails the prefix check on models with preserved thinking, such as `claude-fable-5-2`. Where the API can work it out, the message continues with a sentence naming the change. It may point to `system`, `tools`, the first differing message or block, missing or new content, or an earlier thinking block that is missing or out of order. Search for the edit ahead of the first block the API names. Treat that sentence as information for a person: its wording can change, so code shouldn't match it.